**Questions and Answers: Create Listing for Etsy**

**What is Create Listing for Etsy?**
It is a plugin listed in the Claude marketplace. Given a photo and a few facts, it creates an Etsy listing made up of a title, 13 tags, a description and a category.

**What happens to the listing once it is written?**
The plugin saves it as a draft for the seller to check.

**What if a draft could not be created?**
That situation is one of the cases for missing-facts-check, one of the plugin's skills. The skill works out which facts the Etsy listing still needs before it can be saved as a draft. It then asks only for those facts. Sellers can also turn to it when they want to know what is missing or what Etsy requires.

**Can the plugin handle products that are never shipped?**
Yes. The digital-listing skill covers digital downloads, and it applies when the buyer gets files instead of a parcel. Printables, templates, patterns, SVGs and planners are the kinds of download named in its description. The Etsy listing that it creates gives clear file details and has no shipping. A seller of a sewing pattern or a printable planner would use this skill.

**Does the plugin include a connector?**
It includes one, named Makebox, alongside its skills. The Makebox connector connects to mcp.makebox.ai.